**Null compaction block: 400 in staging, 200 in production**

*Both environments create a Claude API message thread from the `compaction` block. Staging rejected a block with `content: null`, and production accepted it. Why the mismatch?*

Compare the beta headers. When the request carries `compact-2026-09-04`, a `null` block causes a 400 error. Without that header, the API ignores the block and reports no error, which is the worse outcome: the new thread starts with none of the conversation.

A `null` value means threshold compaction (beta) stopped at its trigger without writing a summary. Inspect `content` yourself before sending the create request, and never start a thread from such a block. Resend the request, write your own summary if no async tool call is running, or send the full conversation without `thread`.